Searching a parish register takes minutes on a genealogy site, and its client awaits each search in turn, so five agent requests queue behind one another.

The TypeScript reference loop for Claude Managed Agents (beta) answers calls side by side. After each event, its `updateTasks` function computes a map of needed `steps`, keyed `${step.name} ${call.id}`, and compares it with `tasks`, the map of `AbortController`s:

```typescript
for (const [key, task] of tasks) {
  if (!steps.has(key)) task.abort();
}
for (const [key, start] of steps) {
  if (tasks.has(key)) continue;
  const task = new AbortController();
  tasks.set(key, task);
  start(task.signal).catch((error) => {
    if (task.signal.aborted) return;
    console.error(error);
    process.exit(1);
  });
}
```

New steps start without being awaited, and unneeded ones are aborted. An aborted task's error is ignored; any other error is logged and ends the process. The app's own `callTool` and `approvedByUser` functions receive the task's `AbortSignal` and should stop when it aborts.